A wait of several minutes, or even hours for bigger repositories, is expected after creating a Project in Claude Security, the beta Claude Enterprise feature in Claude.ai. Staying on the page is unnecessary. During that period Claude is reading the Project's code, writing a threat model, and carrying out the deep initial pass known as the baseline scan. Once that is done, vulnerability scanning becomes continuous, with Claude looking for new commits to the repositories.